**Decision guide: does your question belong at an MCP Financial Services Interest Group meeting?**

Meetings of the Financial Services Interest Group (FSIG) in the Model Context Protocol (MCP) community are an open industry forum with three purposes: sharing common problems, exchanging experience with existing MCP capabilities, and helping participants find relevant Working Groups (WGs) and opportunities to contribute.

**Bring it to FSIG when:**

- You have a problem that other institutions probably share. One model case, which FSIG uses for its data handling topic, is a tool result that mixes licensed market data with a public filing, where the open question is whether the client can tell which data a restriction covers.
- You have used existing MCP capabilities and can share publicly what you learned.
- You want to contribute but do not know which WG covers your area.

**Take it elsewhere when:**

- It concerns OAuth flows, scopes, client registration or token handling. Those belong to the Authorization IG (Interest Group).
- It is MCP-wide attack-surface analysis, which belongs to the Security IG.

**Leave it out when:**

- It calls for legal interpretation, regulatory policy positions, procurement or commercial terms, all of which are out of scope.
- It involves pricing, customer lists or other competitively sensitive information. The MCP Antitrust Policy applies to these meetings, as does the Code of Conduct.

If your question fits, join `#financial-services-ig` on the MCP Contributors Discord. Joining is open to anyone, and you can attend and contribute without approval.